**`Unsupported platform: <platform>-<arch>. No compatible Claude Code binary found.`**

This was the wording the Claude Code VS Code extension used before v2.1.290 when it looked for its bundled copy of Claude Code and found none built for the computer. The later form names the needed build, for example `The Claude Code program for this computer, the Linux (linux-x64) build, could not be found.` The two texts describe one failure.